When a Claude Code session goes wrong, Jonas means to report it, but writing up what happened takes time and he usually skips it. His notes file of unreported glitches keeps growing.

Claude can write the first draft. Claude Code 2.1.247 (August 26, 2026) added the `SendFeedback` tool: when something goes wrong in a session, Claude can use it to draft a feedback report. The draft is for the user to review and send, and both steps happen from the `/feedback` command.

So Jonas opens `/feedback`, reads what Claude prepared, and sends it if it describes the problem properly. A teammate who finds the drafts unnecessary can turn the behavior off with the `feedbackDrafts` setting.